Verisk Underwriting Intelligence, a plugin for Claude, is designed for people who work in insurance. Its marketplace listing names three groups directly: underwriters, actuaries and product teams. The listing then extends the intended audience to "other insurance professionals" as well. These users work with select Verisk underwriting content inside Claude, provided that they are authorized customers.